Claude Platform on AWS and Amazon Bedrock coexist, so a developer picks between them by need. Claude Platform on AWS fits when the requirement is AWS-native IAM access control and billing together with full Anthropic API parity, meaning an API surface that matches the first-party Claude API, apart from some per-feature exceptions. Bedrock fits when the requirement is Bedrock's own ecosystem.